Choose with permanence in mind: as soon as a workspace uses the bucket, it's bound to that organization and its storage destination is no longer deletable. Moving elsewhere later begins with a request to your Anthropic account team. Prepare either a new bucket reserved for this organization or the one it already has, and finish creating and testing before enabling the feature. These rules govern customer-owned storage on Google Cloud Storage for the beta Enterprise Frontier Safeguards on Claude Models on Google Cloud (Anthropic managed).